Six engineers at a real-estate listings site share one admin key through a team vault, since each of them occasionally adjusts what Claude can reach from Slack. Their manager assumes that a person can remove only the restrictions that they wrote themselves.

The Claude Tag API, a beta for Claude Enterprise organizations only, doesn't work that way. An Enterprise Admin API key with the `write:claude_tag` scope can widen Claude's network access in two ways: it can add domain entries that allow hosts, and it can delete block entries, whoever added them. The exception is read-only entries, which the API can't update or delete.

The manager should limit who holds a key with `write:claude_tag`. Engineers who only audit which hosts a Claude Tag Bundle allows or blocks need the `read:claude_tag` scope, which covers reading.